# Code Review: A Scheduled Managed Agents Deployment

This review covers part of a request body for `POST /v1/deployments`, the beta Claude API endpoint that creates a Managed Agents deployment (an agent configured to run autonomously). The author wants a daily run with a $25.00 cap per session on a fixed commit. The submitted fragment is incorrect:

```json
{
  "budget": {"type": "limit", "max_list_cost": {"amount": 25.00, "currency": "usd"}},
  "schedule": {"type": "cron", "expression": "@daily"},
  "resources": [{
    "type": "github_repository",
    "url": "https://github.com/example-org/reports",
    "checkout": {"type": "commit", "sha": "main"}
  }]
}
```

**Amount.** `amount` must be a string of integer digits in minor units (cents), without leading zeros and no longer than 19 characters. $25.00 is `"2500"`. The string form exists so that float rounding is never applied.

**Currency.** The ISO-4217 code is uppercase, and `USD` is the only one currently supported.

**Expression.** Shortcuts like `@daily` are unsupported, as are seconds or year fields and the characters L, W, # and ?. Write five POSIX fields: minute, hour, day-of-month, month, day-of-week.

**Timezone.** Once `schedule` is set, `timezone` is required alongside `expression`, and it must be an IANA identifier.

**Checkout.** A `commit` checkout needs a full hexadecimal SHA of 7 to 64 characters. A branch is written as `{"type": "branch", "name": "main"}`, and omitting `checkout` selects the default branch.

Corrected fragment:

```json
{
  "budget": {"type": "limit", "max_list_cost": {"amount": "2500", "currency": "USD"}},
  "schedule": {"type": "cron", "expression": "0 0 * * *", "timezone": "UTC"},
  "resources": [{
    "type": "github_repository",
    "url": "https://github.com/example-org/reports",
    "checkout": {"type": "commit", "sha": "3f2a9c1d8e7b6a5f4c3d2e1f0a9b8c7d6e5f4a3b"}
  }]
}
```

With this schedule the deployment fires automatically at midnight UTC each day.